An integrations developer has a Claude Code plugin with two MCP servers. She wrote stand-in answers for one server's tools, but wants tests to hit the other for real.

`claude plugin eval` (v2.1.269 or later) handles this with mocks, which answer MCP tool calls in place of a real server. The default, `--mocks record`, answers calls from mocks and saves agent-mock answers for replay. Adding `--allow-real-servers` to that mode also starts the real servers that have no mock, which is her case. `--mocks off` ignores mocks entirely and starts the plugin's real MCP servers.

Starting a server isn't enough: its tools also need a grant by name, in the form `mcp__plugin_<plugin>_<server>__<tool>`.

```bash
claude plugin eval . --allow-real-servers --allow-tools "mcp__plugin_my-plugin_github__*"
```